A managed device, in a Claude Desktop deployment for Claude for Government, is one whose configuration profile sets `bootstrapUrl`, `disableDeploymentModeChooser`, or any other key apart from the few that Claude Desktop exempts. The configuration profile is what the agency's device management system pushes to the machine. On such a device the app's built-in configuration window becomes read-only, and Claude Desktop ignores any configuration that was saved in that window. Developer mode offers no way around this: with it turned on, the window stays read-only, so a user can view the connection but cannot change it.